**Side by side: what each analytics API reports about a single user's day**

Anthropic's two product analytics APIs both produce daily figures per user, and both include Claude Code. The lists of measures and the organizations that they serve are different.

*Claude Code Analytics API.* This API is part of the Admin API and is meant for organizations that use the Claude Platform. Its subject is Claude Code productivity, and for each user and day it reports:

- sessions
- lines of code
- commits
- pull requests
- tool acceptance
- estimated cost by model

A cURL request names a date in `starting_at` and authenticates with a Console Admin API key, held here in the `ANTHROPIC_ADMIN_KEY` variable:

```bash
curl "https://api.anthropic.com/v1/organizations/usage_report/claude_code?starting_at=2025-09-08" \
  -H "anthropic-version: 2026-10-21" \
  -H "x-api-key: $ANTHROPIC_ADMIN_KEY"
```

*Claude Enterprise Analytics API.* Claude Enterprise organizations use this one for organization-wide engagement, adoption and cost data across Claude products. Its user activity data, also daily and per user, spans several products:

- chat: conversations, messages, projects, files and artifacts
- Claude Code: sessions, commits, pull requests, lines of code and tool actions
- Chat and Cowork unified: chat activity and Cowork sessions
- other Claude products

Four measures appear in both Claude Code lists: sessions, commits, pull requests and lines of code. On tools, the Claude Code Analytics API lists tool acceptance, while the Enterprise user activity lists tool actions. An engineering manager in a Claude Console organization who wants commits next to estimated cost by model uses the first API. A Claude Enterprise analyst who wants one employee's chat messages next to that employee's Claude Code sessions uses the second.